The SDK's tool runner takes over the round trip that client tools require on Claude Platform. Without it, a developer writes code that reads each `tool_use` block (Claude's request to call a tool), executes the function, and sends a `tool_result` block back. With it, the SDK runs the developer's tools and returns their results to Claude automatically. It suits developers who would rather not write that exchange themselves.